Someone whose meetings are spread across Zoom, Teams, Meet and Slack, and who wants those conversations captured and transcribed for use with Claude, can look to Grain. The Claude marketplace on claude.com offers it with an "Add to Claude" button under the line "Put your meetings to work". By the listing's own account, the capture happens wherever the meetings take place, on those four platforms and others.